`@JavascriptInterface` is the mechanism that the Zoom plugin's virtual-agent skill names for handling callbacks when Zoom Virtual Agent runs in an Android WebView. Callback handling is the fifth step of the skill's seven-step Android WebView lifecycle and follows the injection of the bridge script. In the sixth step, the app routes URL actions and handoff payloads.